Claude Code v2.1.216 changed how resuming handles a missing custom agent. Before that version, a session whose agent couldn't be found simply carried on as the default agent with no warning. The search also covered only the directory you resumed from, so resuming from any other directory lost a project-scoped agent. Since v2.1.216, Claude Code checks the session's original directory first when it is trusted, and warns that the agent is "no longer available" if it finds none.